Seven days to resolve a security or critical bug, and two business days to acknowledge and triage an issue: these are the response times expected from maintainers of a fully supported Model Context Protocol (MCP) SDK. Clear documentation of the stable release and of SDK versioning is required alongside them. Together they form the SDK maintenance requirements for Tier 1 in SEP-1730, created on 2025-10-29 and preserved as a historical record that omits protocol changes made after finalization.